However your other Google Cloud Marketplace purchases count toward a Google Cloud spend commitment, Claude usage bought through the Anthropic-run Marketplace listing counts the same way. A buyer who already knows how Marketplace purchases apply to the company's commitment can apply that treatment here too. The listing in question is Claude Models on Google Cloud (Anthropic managed).